**Switching advisor, subagents and workflows separately**

Spawning session threads, starting workflow runs and consulting an advisor model can each be turned on or off without affecting the others when an agent is created in Claude Managed Agents (beta, `POST /v1/agents`, beta header value `managed-agents-2026-04-01`). Unless told otherwise, the first two are on and the advisor is off. They correspond to `subagents`, `workflows` and `advisor`, and every object sent must state its `type`. The configuration that groups them is `multiagent` with type `multiagent_20261001`. This example turns off only workflows:

```json
{"multiagent": {"type": "multiagent_20261001", "workflows": {"type": "disabled"}}}
```